`feature-name-YYYY-MM-DD` is the pattern that Claude API beta feature names typically follow: a hyphenated description of the feature, then a year, month and day. A beta name is the string sent in the `anthropic-beta` request header to enable an experimental feature. The context editing beta illustrates the shape with `context-management-2025-06-27`, where `context-management` is the feature part and `2025-06-27` is the date part.

```http
anthropic-beta: context-management-2025-06-27
```